Andre manages projects at a construction company whose staff ask Claude to pull files from Google Drive and summarize Slack threads. After IT switched Claude's processing to US servers, he told his team that everything Claude touches now stays in the country.

That statement goes too far. The setting IT turned on is US-only inference, available on usage-based Claude Enterprise plans, and it applies only to inference: where Claude's models process requests. Connectors and third-party services fall outside it. When Claude works with a connected service such as Slack or Google Drive, that service processes data on its own infrastructure, which may be located outside the United States. US-only inference does not change where those services operate. Andre can accurately say that Claude's model processing runs in the US, and leave connected services out of the claim.